**`Federation.Issuers.New` and `List` (Anthropic Go SDK, beta)**

`client.Beta.Organization.Federation.Issuers.New` creates a federation issuer for an organization. It takes `anthropic.BetaOrganizationFederationIssuerNewParams`, calls POST /v1/organizations/federation_issuers, and returns `*anthropic.BetaFederationIssuer`. The `List` method on the same beta service of the Anthropic Go SDK takes `anthropic.BetaOrganizationFederationIssuerListParams`, calls GET on that path, and returns `*pagination.PageCursor[anthropic.BetaFederationIssuer]`.

```go
client.Beta.Organization.Federation.Issuers.New(ctx context.Context, params anthropic.BetaOrganizationFederationIssuerNewParams) (*anthropic.BetaFederationIssuer, error)
client.Beta.Organization.Federation.Issuers.List(ctx context.Context, params anthropic.BetaOrganizationFederationIssuerListParams) (*pagination.PageCursor[anthropic.BetaFederationIssuer], error)
```